**Division of work: your side and Anthropic's side in EFS platform approval on Google Cloud**

Enterprise Frontier Safeguards (EFS) is a beta feature (Google Cloud says Preview) for which a platform, a company serving Claude to its own end customers, keeps retained prompts and responses in its own Cloud Storage bucket. Reaching the point where buckets can be built takes contributions from two parties.

**What you bring**

- An Anthropic organization on the Claude Console at platform.claude.com. It was created as a company, not via Google Cloud Marketplace, and you are its Organization Admin.
- A Google Cloud project where you are Owner, used only for end customers with EFS. Production traffic stays out, since the project's requests can be refused while setup is under way.
- A workstation with Terraform 1.9 or later, `jq`, the `ant` CLI and the gcloud CLI, signed in with `gcloud auth login`.
- An approval request, sent after your projects are linked. It gives the organization's name, says whether you'll use your own encryption key, and lists the number of each project that will call Claude with EFS. Each number comes from `gcloud projects describe PROJECT_ID --format='value(projectNumber)'`.

**What the Anthropic account team does**

- Takes your questions up front if you use domain-restricted sharing or VPC Service Controls, or if another of your Anthropic organizations uses the project.
- Asks you to accept the EFS terms for customer use.
- Approves the organization as an EFS platform.
- Sends the Terraform module for your buckets once approval is given.

**Back to you**

Unpack the module, then check its files the way `module/cms-setup/README.md` describes:

```bash
mkdir module && tar -xf download.tar -C module
```